**A `BLOCKING` verdict on custodian-only data**

An advisor whose only data comes from a custodian, with no investment policy statement (IPS) or sleeve mapping on file, should expect a `BLOCKING` verdict for missing sleeve tags before drift analysis. The result is intended. A custodian's broad security type cannot stand in for an asset-class sleeve, because only the IPS, the model or the advisor defines sleeves. Drift stays uncalculated, hypothetical versions included, while Claude waits for either the IPS or a target allocation with a sleeve mapping. The instruction comes from the portfolio-rebalance-review skill of Anthropic's Claude for Financial Advisors plugin.